**Save to claude.ai** is a cloud icon in the **Skills** menu of Claude for M365 that saves an uploaded skill to the user's Claude account, protecting it if a Microsoft 365 update on Windows opens the add-in on empty storage. The user hovers over a skill they uploaded and clicks the icon. It appears only when the add-in connects to claude.ai with a Claude account. Third-party platform deployments, including those managed from the Enterprise Admin Console, and Claude for Government have no cloud icon. Those users keep each uploaded skill's original file and copy the text of a drafted or edited skill from **Edit skill**.